**Q: I'm the admin of our WorkOS workspace, and a few teammates want to use the WorkOS connector in Claude. My understanding is that I can limit it to lookups or switch it off entirely. Correct?**

That is correct. Admins have two controls over the WorkOS connector for Claude: they can disable it, or they can restrict it to read-only. Separately from those settings, the connector's access is always scoped to what the user's role is allowed to do. Claude acts with each teammate's own WorkOS identity and permissions through OAuth 2.0 authentication, never a shared API key. If you leave changes enabled, destructive and billing-sensitive actions still require explicit confirmation before they run.